**The 200-line and 25KB limit on auto memory in Claude Code**

Two hundred lines, capped at 25KB, is how much of a project's memory index Claude Code loads when a session begins, and the load happens only while auto memory (Claude's saved cross-session notes) is on. The index itself is a set of pointers, with details kept in separate topic files. Claude writes and revises it during its work, though editing or removing it yourself is allowed. The file in question is `MEMORY.md`, at `~/.claude/projects/<project>/memory/MEMORY.md`.